**How to Set Up the Firefox Control Plugin**

Firefox Control, a Claude marketplace plugin that lets AI assistants work with Mozilla Firefox, comes in two parts. The extension needs a separate Firefox add-on component, so setup involves both pieces, and the add-on comes first.

**Step 1: Install the Firefox add-on.** It is available at this address:

https://addons.mozilla.org/en-US/firefox/addon/browser-control-mcp/

The address ends in `browser-control-mcp`, which differs from the plugin's marketplace name, Firefox Control.

**Step 2: Copy the secret key.** The add-on's settings page opens automatically. The secret key is on that page, and you copy it from there.

**Step 3: Paste the key into the extension.** Put the copied secret key into the configuration of the Firefox Control extension. The key always travels in this direction, from the add-on's settings page into the extension's configuration.

**Step 4: Grant consent per domain for webpage content.** Completing the key exchange does not by itself open every webpage to the assistant. Explicit user consent is required for each domain before any webpage content is accessed, and you give it through browser-side permissions in Firefox. If you want an assistant to read pages on two different domains, each of those domains needs your consent.